Adspirer Search Ads, a Claude marketplace plugin for Google Ads and Microsoft Advertising (Bing Ads), has users create campaigns through conversation rather than dashboards. According to its listing, a user can give it an objective such as "more demos under a $50 cost-per-lead", and the plugin turns that objective into well-structured search campaigns. The listing adds that it keeps working after launch.